"Accessing Claude with the API" is the first section of the Claude Academy course "Claude with Google Cloud's Vertex AI". Its nine lessons are Accessing the API, Vertex AI Setup, Making a request, Multi-turn conversations, System prompts, Temperature, Response streaming, Controlling model output and Structured data. A quiz on accessing Claude with the API follows the last lesson and ends the section.